One class period on plate tectonics, with students reading below, at and above grade, needs shared concepts in different wording. A teacher can ask for one-page handouts labeled A, B and C for those three groups, differing in vocabulary and sentence length, plus a deck of 8–10 slides and an exit-ticket worksheet whose 3 questions are identical for everyone. The inputs are a photographed textbook spread, the state standards as a text file and a CSV listing each student's level. This scenario is Claude Academy's worked example for Claude Cowork with Claude Opus 5.5.